Lead generation without expensive vendor tools became possible for one Claude Enterprise customer once its sales teams set up their own Claude workflows to watch media sources and industry announcements. The saving, according to Anthropic's case study, comes to dozens of hours each week. Reps also spend significantly less time on administrative work around meetings, a gain credited to Claude and above all its Model Context Protocol (MCP) integrations by Michael Santos, Global Head of Sales at Chronograph.